Step 2.5 of the `tres-erp-rule-suggestions` skill, part of the TRES Finance plugin for Claude Code, is the account gap analysis. Claude compares the accounts that exist in the organization's chart of accounts (CoA) with those the ERP rule engine needs and flags anything missing before any rules are designed. The step closes with a firm condition: "Only proceed to rule design after the CoA has all needed accounts."